# Handover memo: the Compliance API sync jobs

You are inheriting the jobs that read from the Claude Compliance API. These four points explain how the shared client is organized.

**One place sets the version header.** Every request sends `anthropic-version` with an available API version. If that setting ever goes blank or names something unavailable, each endpoint returns a 400 `invalid_request_error` like `anthropic-version: "2026-10" is not a valid version`. Dropping the header is harder to notice, because `anthropic-version: header is required` comes from only some endpoints, the Security posture endpoint among them.

**There are two pagers, and both are needed.** The first serves the Activity Feed, chats, and chat messages by copying `first_id` or `last_id` from one page into `after_id` or `before_id` on the next call. The second passes `next_page` back as `page`. It handles organizations, users, roles, role permissions, groups, group members, projects, project attachments, local and remote sessions, and session messages. A malformed `page` token is a 400 `invalid_request_error` with endpoint-specific wording.

**Nobody builds a cursor.** These values are opaque strings, never to be assembled from object IDs. The chat and chat message endpoints reject an undecodable one with `Invalid pagination cursor for 'after_id'`. The Activity Feed echoes the value, as in `Invalid activity_id format: 'activity_invalid123'`, when it is neither an issued cursor nor a well-formed activity ID.

**The local transcript job sometimes starts over.** Local sessions run on users' machines, and their messages endpoint can return this 400:

```text
The page cursor has expired. Restart the walk without a page parameter; results will reflect the current retention boundary.
```

The job then drops `page` and begins a new walk, meaning a new pass through the pages. Message counts can shrink afterward, since anything that has aged out of the retention period by then is no longer returned.